Attribution and a disclaimer must repeat on each page of a generated company tear sheet, so they are placed in the Word document's real footer instead of inline body text. The attribution is "Data: S&P Capital IQ via Kensho | Analysis: AI-generated | [Month Day, Year]", followed by "For informational purposes only. Not investment advice." Both lines are centered, italic, 7pt and colored #666666, and for a given company the wording does not change by audience. The requirement is set by the tear-sheet skill of the S&P Global plugin in Anthropic's anthropics/financial-services repository.